**Q: I've turned one of our specialist subagents into a skill with some tools. How do I tell whether the new version holds up against the old subagent?**

Anthropic's October 22, 2026 article on folding subagents calls this the "folded in vs kept" comparison and says the `/claude-api hillclimb` skill can be used for it. Once a single subagent has been folded into a skill plus tools, you let hillclimb iterate on the skill and the tool descriptions, then see whether the folded version matches or beats the original subagent. Hillclimb improves an app against an existing eval, so have one in place first. The article also advises looking at which tasks flipped between versions, not only at the final score.